`ListenerNotification` is a frontend component, located at `client/components/ListenerNotification.tsx`, in the Listeners specification of the email-agent demo (anthropics/claude-agent-sdk-demos). It renders one notification from a listener, an event-driven TypeScript script, showing the listener name, the message and the timestamp as local time. Its colors depend on priority: gray for low, blue for normal and red for high.

```typescript
const priorityColors = {
  low: "bg-gray-100 border-gray-300",
  normal: "bg-blue-100 border-blue-300",
  high: "bg-red-100 border-red-300"
};
```